Someone migrating from SQL, designing a data model, reviewing a schema, or troubleshooting a performance issue caused by schema problems is in one of the situations named for a particular MongoDB skill. It deals with schema design patterns and anti-patterns, is called `mongodb-schema-design`, and is included in MongoDB (Self-Managed MCP), a plugin in the Claude marketplace.